Python 3.12 or 3.13 and `git` are needed only by participants who use tau2-bench as their eval, the path known as Option B. Every participant, including those who bring an eval of their own, needs Claude Code and an `ANTHROPIC_API_KEY`. These are the prerequisites given in the README for the Code with Claude workshop "Picking the Right Model".